An operator created a new environment, started a session in it, and nothing ever picked the work up. Under the openshell-policy quickstart in anthropics/claude-quickstarts, an environment nobody mapped gets no worker. Each kind of agent runs in a self-hosted environment of its own, and she must map it, on the sandbox host, to a profile, the set of policy files for that kind of agent:

```sh
agentpolicy environment set <env_id> <name>
```

One more step matters. Whoever creates a session chooses its environment, and with it the profile, so a session creator could place an agent under a profile meant for another. She therefore lists the agents a profile admits under `profiles.<name>.agents` in `agentpolicy.yaml`. Tagging will not substitute for this, because nothing in a session's or an agent's metadata is read.